# Case study: keeping a long session healthy with the Claude Agent SDK for TypeScript

A team builds a dashboard for agent sessions that run for a long time. Four SDK features shape the design.

The first concern is the open connection. The dashboard uses the browser SDK, and users often switch away from it. Version 0.3.304 gave the browser SDK `suspendSseStream(query)` and `resumeSseStream(query)`. The team calls the first to close the query's event stream and the second to reopen it later, and the query does not end in the meantime.

Sign-in lifetime comes next. Result messages gained `credential_expires_at` in version 0.3.318, stating when the stored claude.ai sign-in in use ends. Since the field is optional, the dashboard shows an expiry notice only when a result includes it.

An early prototype marked a subagent as stuck whenever its progress summary was late. The team dropped that rule after reviewing the 0.3.318 change to `agentProgressSummaries`. A summary can wait as long as 5 minutes while the subagent awaits a response on a likely-cold prompt cache, and no summary goes out if the subagent ends before then. A late or missing summary therefore does not prove a stall.

Hooks, the callbacks that check the agent's actions, were the final piece. Version 0.3.317 added a warning message in the stream for a failed hook callback, and the dashboard displays it. On hook matchers that guard important actions, the team sets `onFailure: "block"`, also from 0.3.317, so that an action is blocked when its hook throws or returns invalid output.